A small booking startup serves everything from one hostname: the API and the address that hands out OAuth 2.0 access tokens. When Leila, the organization Owner, connects that server so Claude can call the API from Slack, Claude Tag says "The allowed hosts can't include the token endpoint's host".

An authorization server connection in Claude Tag's federated agent access accepts two layouts, and Leila's developers can choose either. The first separates the hosts, with the token endpoint on one, for example `auth.example.com`, and the APIs on another, such as `api.example.com`. The second gives the token endpoint's address a folder of its own, as `/oauth2` does here:

```text
https://auth.example.com/oauth2/token
```

With such a folder in the address, the endpoint doesn't need a separate host. The address still can't carry a port number, query or fragment.